Owen, a QA engineer whose company uses Claude Desktop on third-party (3P) with an LLM gateway, used to let Claude work unattended. Now Code keeps asking his permission and shows **Auto mode can't check actions in this session**.

Auto mode relies on a safety check that reviews Claude's actions and blocks risky ones. This message means that Claude Code's built-in safety check has ended, so Code asks Owen to approve the actions it used to review. No safety check has looked at them. Owen should read each action before selecting **Allow once**; selecting **Deny** ends the turn.

Claude Desktop doesn't always ask. In a task, in a scheduled task, and where Auto mode block rules are set, it refuses these actions instead. Owen reports the message to whoever manages Claude Desktop or the gateway.